**Briefing: Auto, the model router for Claude Enterprise (beta)**

On December 14, 2026, Anthropic announced the beta of Auto, a model router for Claude Enterprise. A model router is a feature that selects which model handles a request, so the person using Claude does not have to pick one by hand. Admins at eligible Claude Enterprise organizations can turn Auto on. Eligibility is limited: not every organization qualifies, and Anthropic points readers to its Help Center for more information.

Auto works inside the unified Claude experience, where it sets two things for each new chat: the model and the effort level. When Auto is selected in the model picker, the router chooses among three models, Claude Haiku 5.5, Claude Sonnet 5.5 and Claude Opus 5.5, and pairs its choice with an effort level. The decision is based on the first message of the new chat. Members are not locked in by that choice and can still switch models at any time.

Billing follows the model that the router selects. Each chat is charged at the standard rate for whichever model Auto picked, so a chat sent to Claude Opus 5.5 is billed at the Opus 5.5 standard rate and a chat sent to Claude Haiku 5.5 at the Haiku 5.5 standard rate. For this reason Anthropic says that the effect on cost varies from one organization to another.